A QA tester at a fitness company files a bug: on her iPhone, tapping the button to enter a live class does nothing useful, and the meeting never opens. The engineer asks what details to collect. The app uses the Zoom Meeting SDK for iOS, and the "Meeting SDK (iOS) Pointers" page in the partner-built Zoom plugin, part of Anthropic's knowledge-work-plugins repository, names three things to capture when debugging join failures:

- the SDK version
- the init and join return codes, meaning the codes returned when the SDK is initialized and when the app tries to join
- any confusion between the meeting number and the meeting UUID

The last item concerns two different identifiers that can be mixed up. The tester adds the version and both return codes to the ticket, and the engineer checks which identifier the app passed.